`/ip-legal:takedown`, the DMCA skill in the ip-legal plugin of Anthropic's claude-for-legal repository, carries a warning about counter-notices, the §512(g)(3) documents it drafts in `--counter` mode. It notes that a counter-notice consents to federal court jurisdiction in the claimant's district, or in a designated district for non-US subscribers. The skill adds: "This is not a formality."